**Comparing Three Groups of PitchBook Premium Tools for Claude**

The tools that PitchBook Premium adds to Claude can be sorted by what their names refer to. PitchBook Premium is the Claude marketplace listing that brings PitchBook's private capital market intelligence into Claude, and three groups of names cover most of its tools.

| Group | Count | Tools |
|---|---|---|
| Company-related | 7 | `pitchbook_get_company_deals`, `pitchbook_get_company_investors`, `pitchbook_get_company_financials`, `pitchbook_get_team_members`, `pitchbook_get_employee_counts`, `pitchbook_get_similar_companies`, `pitchbook_get_public_equity_data` |
| Deal, investor and fund | 6 | `pitchbook_get_deal_participants`, `pitchbook_get_deal_cap_table`, `pitchbook_get_investor_funds`, `pitchbook_get_investor_investments`, `pitchbook_get_fund_lp_commitments`, `pitchbook_get_fund_portfolio_holdings` |
| Analysis | 5 | `pitchbook_get_news_analysis`, `pitchbook_get_call_transcripts_analysis`, `pitchbook_get_private_market_reports_analysis`, `pitchbook_get_public_market_reports_analysis`, `pitchbook_get_help_center_analysis` |

The company-related group is the largest of the three and has the least uniform naming. Only its deals, investors and financials tools carry the word `company`, while the others are named for team members, employee counts, similar companies and public equity data.

Names in the second group fall into three even pairs: two for deals, two for investors and two for funds. It overlaps in vocabulary with the first group, so word order matters. `pitchbook_get_company_deals` is named for a company's deals, whereas `pitchbook_get_deal_participants` is named for the participants in a deal. In these names, "cap table" is short for capitalization table and "lp" stands for limited partner.

Analysis tools are the easiest to recognize, because all five end in `_analysis`. They are named for kinds of material: news, call transcripts, private market reports, public market reports and the help center.